Ranking open on-call items by "will this page you?" instead of by age, and treating a preventable repeat as a gap in the playbook with a proposed amendment to a reference file (the kit's rule 9: fix the playbook, not just the incident), are two rules for the detailed weekly handoff. Ahead of those items, every incident gets one linked sentence for a fresh reader, a judgment on pattern versus one-off and systemic risk, and a recommendation of nothing, monitoring or a named action. Together these make up the full doc that the `handoff` skill in Anthropic's On-Call Kit has Claude write.